Personal commands are the Claude Code slash commands that are available everywhere, meaning in all of a user's projects. They are Markdown files kept in `~/.claude/commands/`, and `/help` displays them with the label "(user)". According to the command-development skill in Anthropic's plugin-dev plugin, this location suits personal workflows and cross-project utilities.